`session.ttl_hours` determines how often developers sign in again to a Claude apps gateway when the identity provider (IdP) issues no refresh tokens. In that case both sign-in rate limits, `device_authorization` and `device_verify`, should stay raised after a rollout and be sized to cover the repeat sign-ins as well. An IdP that does issue refresh tokens lets Claude Code renew sessions silently, so both limits can be lowered again once the rollout is over.